A travel-booking assistant in Go serves many customers through one shared Claude client. When a customer reports an odd exchange, the on-call developer matches timestamps by hand to work out which traced calls belonged to that chat. She would prefer to label each call with the chat it came from.

OpenTelemetry tracing in the Anthropic Go SDK accepts a conversation ID, a string that names the conversation. It can be set as a request option on one call with `option.WithOpenTelemetryConversationID`, passed after the request parameters:

```go
message, err := client.Messages.New(ctx, params, option.WithOpenTelemetryConversationID("conv_42"))
```

`params` holds the usual Messages request, and `"conv_42"` stands in for the assistant's own chat identifier. Since the option is supplied per request, the shared client can pass a different ID for each customer's call.